Among Claude's Opus models, one takes a thinking token budget at available status, though not on every platform. Azure-hosted Microsoft Foundry and the non-bedrock-runtime Amazon Bedrock omit it. It is covered by Anthropic-hosted Microsoft Foundry, Amazon Bedrock (bedrock-runtime), Claude Platform on AWS, both Claude Models on Google Cloud offerings (Anthropic managed and Google managed) and the Claude API. That model is Claude Opus 4.5, and the Messages API setting is extended thinking (`thinking.type: "enabled"` with `budget_tokens`), a legacy feature whose recommended alternative is adaptive thinking.